To get a pre-meeting briefing agent running as a Claude Managed Agent from Anthropic's anthropics/financial-services repository, set three variables and run one script. The exports are `ANTHROPIC_API_KEY`, `CRM_MCP_URL` and `CAPIQ_MCP_URL`. Because the script path is relative, the command is run from inside the template's own directory, and its argument is the slug of the Meeting Prep Agent, `meeting-prep-agent`.

```bash
export ANTHROPIC_API_KEY=sk-ant-...
export CRM_MCP_URL=... CAPIQ_MCP_URL=...
../../scripts/deploy-managed-agent.sh meeting-prep-agent
```